**The installation UI for MCP Bundles in Claude Desktop**

The installation UI in Claude Desktop opens whenever a user starts installing an MCP Bundle (`.mcpb`), a packaged local MCP server. In it, the user reviews the extension's details and permissions, configures required settings, grants permissions, and completes the installation. It appears for each install method: double-clicking the file, dragging it into the window, or selecting it through the Extensions settings.